# Briefing: stress scenarios and counterparty monitoring with agents

**Subject.** Anthropic's guide "The AI investment firm" gives four main use cases for risk management in the middle office. They are drafting daily risk commentary, investigating limit breaches, designing and testing new stress scenarios, and validating models and monitoring counterparties. This briefing covers stress scenarios and the counterparty half of the fourth use case.

**Stress scenarios.** A stress scenario is a set of market conditions used to test how a firm's positions would perform. The guide refers to a standard set of scenarios that replays past market events. Agents add to it by proposing new coherent scenarios. They run each proposal through the firm's risk engine and then explain which positions drive the P&L, meaning profit and loss. Risk committees review the new scenarios next to the standard set.

**Counterparty monitoring.** A counterparty is an outside party that the firm deals with. The guide names prime brokers, exchanges and custodians, and it includes other counterparties as well. Scheduled agents watch three kinds of information on them:

- ratings
- spreads
- news

The agents reach this information through credit-data connectors.

**How the two differ.** The stress work uses the firm's own risk engine and positions, and its results go to risk committees. The counterparty work looks at information about outside parties and is carried out by agents that run on a schedule.